**events.stream and events.send in Claude Managed Agents**

`client.beta.sessions.events.stream(session_id)` opens a session's event stream in the Python SDK, and `client.beta.sessions.events.send` posts events to the session. Claude Managed Agents (beta) sessions are event-driven, so a turn opens the stream, sends a `user.message` inside it, and reads events until the session goes idle. Reply text arrives in the text blocks of `agent.message` events.

```python
with client.beta.sessions.events.stream(session_id) as stream:
    client.beta.sessions.events.send(
        session_id,
        events=[
            {
                "type": "user.message",
                "content": [{"type": "text", "text": user_text}],
            }
        ],
    )
    for event in stream:
        if event.type == "agent.message":
            for block in event.content:
                if block.type == "text":
                    print(block.text)
        elif event.type in ("session.status_idle", "session.status_terminated"):
            break
```